**Q: How big is the Zoom Mail API? Operation count and main areas?**

The Mail reference in the Zoom plugin, a partner-built Claude plugin in Anthropic's knowledge-work-plugins repository, counts 41 endpoint operations across 26 path templates. They are grouped under 10 tags, the category labels used in the API definition.

Messages is the largest tag, with 10 operations. Drafts, Labels and Threads have 6 each. Settings.Delegates and Settings.Filters have 4 each, and Settings has 2. History, Mailbox and Messages.Attachments have 1 each.

The endpoints all sit under `/emails/mailboxes/{email}/`, for example `/emails/mailboxes/{email}/drafts` or `/emails/mailboxes/{email}/labels`. Operations outnumber path templates because several paths accept more than one HTTP method.